Anyone who can open a pull request against a matching repository could walk away with a federated Anthropic token if a Workload Identity Federation (WIF) rule for GitHub Actions is too loose. Runs triggered from forks get through when nothing constrains `ref`, and every repository in the organization qualifies when the subject pattern stops at the owner. The configuration with both flaws is `subject_prefix: "repo:your-org/*"` on its own. The fix for Claude API access is the narrowest `match` block that fits, for example:

```json
"match": {
  "subject_prefix": "repo:your-org/your-repo:*",
  "claims": { "ref": "refs/heads/main" }
}
```